**Following one tool call through three spans**

A single tool call under the Claude Python SDK's `client.beta.messages.tool_runner()` touches three OpenTelemetry spans: the request where Claude asks for the tool, the tool's execution, and the request that sends the result back. One `toolu_` ID ties them together. With content mode recording messages, the first request's output has it on a `tool_call` part and the following request's input has it on a `tool_call_response` part. On the tool's own span, for example `anthropic.custom_tool_use get_weather`, the ID is stored in `gen_ai.tool.call.id`. All of these spans are in beta.